A non-lawyer about to sign an NDA may not have a lawyer to ask. The suggested route is a referral service from the legal profession's regulator: in the US, the state bar; in England & Wales, the SRA or the Bar Standards Board; in Scotland, Northern Ireland, Ireland, Canada and Australia, the Law Society; elsewhere, the local equivalent. Claude shows this guidance at the pre-signature check for GREEN (route to signature) NDAs in nda-review, a skill from the commercial-legal plugin in Anthropic's claude-for-legal GitHub repository.